**We're consolidating Google Cloud projects next year and will create fresh KMS keys. How do I point Claude at the new one when the time comes?**

You can't. A customer-managed encryption key (CMEK) is a one-time choice in Claude. After you attach a Cloud KMS key to a Claude Platform workspace, it can't be removed from that workspace, and a different key can't take its place. Claude Enterprise is just as strict, at a wider scope: the moment the key is added, the whole organization is bound to it, with no removal or replacement.

Choose the project, key ring and key with the consolidation in mind before you commit. Keep the original key alive through the move, because Anthropic can't recover the protected data if the key is deleted.